`IZoomVideoSDKVideoSource` is the virtual video source interface of the Zoom Video SDK for Windows and declares five callbacks. `onInitialize` supplies an `IZoomVideoSDKVideoSender*`, a list of supported `VideoSourceCapability` values and a suggested capability. `onPropertyChange` supplies the list and the suggestion without the sender. `onStartSend()`, `onStopSend()` and `onUninitialized()` take no arguments. This declaration is from the Windows reference in the partner-built Zoom plugin (anthropics/knowledge-work-plugins).

```cpp
class IZoomVideoSDKVideoSource {
public:
    virtual void onInitialize(IZoomVideoSDKVideoSender* sender,
                             IVideoSDKVector<VideoSourceCapability>* supportCapList,
                             VideoSourceCapability& suggestCap) = 0;
    virtual void onPropertyChange(IVideoSDKVector<VideoSourceCapability>* supportCapList,
                                 VideoSourceCapability suggestCap) = 0;
    virtual void onStartSend() = 0;
    virtual void onStopSend() = 0;
    virtual void onUninitialized() = 0;
};
```